**Q: How does RAG work, step by step? I want Claude to answer from my team's documents.**

Retrieval augmented generation (RAG) pairs information retrieval with language model generation, and it happens at runtime, when a query is sent. The sequence is:

1. Relevant information is retrieved from an external knowledge base or document set, based on the input prompt.
2. That information is passed to the model along with the original query. It goes into the context window, the text the model can reference while generating.
3. The model uses the retrieved information to guide its output.

In your case, the team's documents serve as the knowledge base. The order matters: retrieval comes first, and generation follows with the retrieved material already in view.